A developer maintaining a recipe assistant built on Claude trims its prompt, reruns the eval, and sees cost drop slightly. The next day the same configuration produces a different number again, and she can no longer tell whether the edit did anything.

An eval-driven cost-reduction search for a Claude-powered app handles this by setting a noise bar before round 1. The noise bar is a number that answers the question "how big must a delta be to be believed?" It comes from repeat runs of the unchanged configuration, which show how far the measurements move when nothing has been edited.

For the recipe assistant, she runs the current model, prompt and effort setting several times with no changes, looks at the spread across those runs, and writes the bar down as a number. Later candidates are judged against it, and a smaller difference is not believed.